Section 3, Grant of Patent License, of the Claude for Legal Individual Contributor License Agreement v2.2 gives Anthropic, PBC and recipients of software it distributes a perpetual, worldwide, non-exclusive, no-charge, royalty-free patent license that is irrevocable except as stated in section 3 itself. The license is to make, have made, use, offer to sell, sell, import, and otherwise transfer the Work, meaning the products Anthropic owns or manages. It applies only to patent claims licensable by the Contributor that are necessarily infringed by the Contribution alone or by its combination with the Work to which it was submitted.